Omar maintains an agent that audits a large codebase for outdated dependencies. It opens file after file, and the contents of each one stay in the conversation long after the agent has finished with them. The discussion itself is short; the file text is what fills the window.

This bloat comes from tool use, and tool-result clearing is the strategy aimed at it. Clearing drops old tool results that are re-fetchable, meaning the agent could get them again by repeating the call. It keeps the record that the call happened, so the history still shows which files were read.

On Anthropic's API, tool-result clearing is part of context editing, and the relevant setting is `clear_tool_uses`. Omar's file reads qualify because the files can be reopened. He should test his clearing configuration against his own agent's pattern of tool use.